Will an existing admin credential start reading the Activity Feed after a Claude Console organization turns on the Compliance API? No. A key made while the Compliance API was off did not receive `read:compliance_activities`, so a new key is needed. Safety Cases and Safety Notices work the same way: only a key made while the Safety Cases API is available to the organization reaches them. This is how a Console Admin API key (`sk-ant-admin01-...`) behaves, receiving its Compliance API scopes at creation and never gaining more.